**Worked example: finding where Claude Code put the work**

Priya runs several Claude Code sessions on one repository with version 2.1.223 and wants to track where each one writes.

She begins in a terminal and runs `/status`. It reports the session kind as `interactive`, a detail added in 2.1.221 (August 4, 2026). For a background job the same command shows `attached` or `unattended`.

To try a second approach she runs `/fork`. Before 2.1.221 the forked session would have worked in the original session's checkout. That release changed forks to create a new worktree of their own, a separate git working directory, so her experiment's edits land there.

She then leaves a refactor to a background session. Under the behavior introduced in 2.1.221, the session commits and pushes to preserve its work, follows the git instructions in her CLAUDE.md, and opens a draft PR only when the task calls for one. Her task doesn't call for one, so no PR appears. The session's last message reports where the work lives, which background sessions always do at the end.

A fourth task started as a cloud session, and she wants to finish it on her laptop. The `/teleport` hint added in 2.1.223 (August 6, 2026) gives her the local command:

```
claude --teleport <session id>
```